**A find-and-replace tool and a growing input count**

A coding agent upgraded from Claude Opus 4.1 to Claude Opus 5.6 may show two effects. A custom tool that searches a file for an exact string can now receive a value with a newline at its start or end, because string tool parameters retain those newlines, so such tools need review. Multi-turn conversations also include past reasoning in their input tokens. That second effect comes from earlier thinking blocks, which Claude Opus 5.6 keeps in context and Claude Opus 4.1 strips out.